The cold-start-interview skill in the commercial-legal plugin of Anthropic's anthropics/claude-for-legal repository tells Claude to ask the team for seed documents during setup. The request is for 5-10 recent signed agreements, with the note that more is better and that 20 gives a clearer pattern, plus an escalation matrix if the team has one. Claude is to accept them as file paths, Google Drive links or record IDs from a CLM (contract lifecycle management system).